Turning grant makers' financial review of nonprofits from inconsistent manual work into standardized analysis is the job of Grant Guardian, a tool that runs on Claude. Its builder is the Patrick J. McGovern Foundation, or PJMF, a global philanthropy whose focus is AI and data for good. The customer case study about the tool lists the product as Claude Enterprise, the company size as small and the location as North America.